# Pairing session: one enrollment button, three deployments

Two engineers are adding a button that creates an enrollment link, the URL that lets an end customer link their user profile to their Anthropic organization in the Verification Portal.

**Mara:** The Claude API path is finished. It calls `POST /v1/user_profiles/{id}/action_urls`. Can the other deployments reuse it?

**Dev:** Not the one on Claude Platform on AWS. That one makes a different request, with a beta header and no body:

```http
POST /v1/user_profiles/uprof_011CZkZCu8hGbp5mYRQgUmz9/enrollment_url
anthropic-beta: user-profiles-2026-08-18
```

**Mara:** Does the button handler change?

**Dev:** It still reads `url` and `expires_at`, because the response has those same two fields.

**Mara:** Our AWS backend is in Go, and the dashboard is in TypeScript.

**Dev:** Look in the beta namespace. Go has `client.Beta.UserProfiles.NewEnrollmentURL()`, and TypeScript has `client.beta.userProfiles.createEnrollmentURL()`. From a terminal, the CLI command is `ant beta:user-profiles create-enrollment-url`.

**Mara:** Other teams will ask about their languages.

**Dev:** Python and Rust use snake case: `client.beta.user_profiles.create_enrollment_url()` and `client.beta().user_profiles().create_enrollment_url()`. Java is `client.beta().userProfiles().createEnrollmentUrl()`, C# is `client.Beta.UserProfiles.CreateEnrollmentUrl()`, and PHP is `$client->beta->userProfiles->createEnrollmentURL()`.

**Mara:** That leaves our Microsoft Foundry deployment, the one hosted on Anthropic.

**Dev:** The `action_urls` endpoint isn't available on Microsoft Foundry. For that deployment, we create the link from the Claude API organization that created the user profile.

**Mara:** So the handler has three branches: `action_urls` on the Claude API, `enrollment_url` with the beta header on AWS, and the profile's originating Claude API organization for Foundry.